**Showing code to the user in the middle of a turn**

An agent on the Claude API sometimes needs to put precise wording or a code snippet in front of the user while its turn is still running. The way to support this is a tool whose job is to send the user a message. On models such as `claude-fable-5-2` and `claude-sonnet-5-5`, the `thinking` blocks placed before tool calls return only summarized notes. Those blocks, the beta progress updates, therefore can't be relied on for verbatim content.